Nate Parrott is a product designer at Anthropic and the person who built Claude Design. In an article dated July 24, 2026, titled "How the product designer who built Claude Design uses it to explore ideas before building them," he described his use of the tool, which was in beta at the time. He uses it to explore visual ideas, iterate on them and share them early, with work ranging from product prototypes to slide decks and animations.